**A "Managed Agents" label among my API keys**

*Grouped the Console Usage page by API key and got an entry called "Managed Agents". We have no key by that name. What is it, and can I filter to it?*

The label stands for the Anthropic-managed service account that Anthropic creates in each workspace where Claude Managed Agents (beta) sessions run. Sessions started with a workspace key or by a deployment are reported under that account. When **Group by** is set to **API key** on the Claude Console **Usage** page, the account's usage is labeled **Managed Agents**.

To filter to it, open the **Account** filter on the same page. The account is listed there by its ID, which has the form `svac_...`.